**Stopping the client, not the session, on an unclear permission (Managed Agents, Rust)**

A custom tool call may come with no permission value or with one that your code does not know. Executing it would mean acting without a clear allow, so a Rust client of Claude Managed Agents (beta) leaves the tool alone and bails out of its event loop. Bailing out does not close the session. The mechanism is a catch-all arm in the match on the `AgentCustomToolUse` event's `&call.evaluated_permission`, which builds a message string named `problem` and executes `return Err(anthropic::Error::other(problem));`.